# How to publish a new version of the edgartools Skill

In Anthropic's research-desk workshop for Claude Managed Agents (in the cwc-workshops GitHub repository), the analyst agents rely on a custom Skill, a set of instructions that agents load on demand. The file is `skills/edgartools/SKILL.md`, the desk's manual for pulling SEC data. It is uploaded once through the Skills API, kept under versions, and attached to the analyst agents so that they do not have to rediscover the API in every session. Act 4 of the workshop has you improve it.

**1. Edit the file.** Add a pattern you care about. The workshop suggests segment revenue, insider Form 4s, or a sharper year-over-year diff recipe.

**2. Check the folder name.** The upload folder name must match the `name` in SKILL.md, which here is `edgartools-sec-data`. That differs from the local directory name, `edgartools`.

**3. Post the new version.** The command is a multipart POST to the skill's `versions` endpoint, and it reads the skill id from `desk.json`:

```bash
# The upload folder name must match the `name` in SKILL.md (edgartools-sec-data).
curl -sS -X POST "https://api.anthropic.com/v1/skills/$(jq -r .skill_id desk.json)/versions" \
  -H "x-api-key: $ANTHROPIC_API_KEY" \
  -H "anthropic-version: 2023-06-01" \
  -H "anthropic-beta: skills-2025-10-02" \
  -F "files[]=@skills/edgartools/SKILL.md;filename=edgartools-sec-data/SKILL.md"
```

Three headers accompany the request: the API key in `x-api-key`, `anthropic-version: 2023-06-01`, and `anthropic-beta: skills-2025-10-02`. In the form field, the part after `@` is the local path and `filename=` supplies the upload path.

**4. Run an analyst.** The desk's agents reference the skill at `version: "latest"`, so the next analyst session picks up your change automatically.